Crossword hints in a puzzle app come from Claude through the Anthropic Java SDK. For one troubleshooting screen, the developer needs the HTTP side of a call, and was about to rewrite that request by hand with a separate HTTP library.

The SDK already exposes this layer. Placing `withRawResponse()` in front of any HTTP method call gives access to the status code, the headers and the raw response body:

```java
MessageCreateParams params = MessageCreateParams.builder()
    .maxTokens(1024L)
    .addUserMessage("Give a hint for: river through Vienna")
    .model(Model.CLAUDE_OPUS_5_6)
    .build();

HttpResponseFor<Message> response = client.messages().withRawResponse().create(params);
```

The request parameters are built as usual. What changes is the return type: the plain `client.messages().create(params)` yields a `Message`, while the prefixed call yields an `HttpResponseFor<Message>`, so the receiving variable must be declared accordingly.